Where does the unchanging part of the prompt end? That question decides how prompt caching is set up for a Claude Messages API request. If a product manual opens every call and only the user's question varies, the manual is the stable prefix. Its final block is the one that receives the caching field, `cache_control`.

```json
"system": [
  {"type": "text", "text": "<product manual...>", "cache_control": {"type": "ephemeral"}}
],
"messages": [{"role": "user", "content": "How is the filter replaced?"}]
```